All at once, rather than piece by piece, is how a conversation summary reaches a streaming client of the Claude Messages API. When threshold compaction (`compact_20260112`, beta `compact-2026-01-12`) summarizes older context during a streamed request, the client can note the start on `content_block_start`, but it gets no partial summary text. One `content_block_delta` delivers the whole summary and `content_block_stop` closes it. Unlike text blocks, the `compaction` block follows this one-delta pattern.